# How Claude Platform on AWS maps API routes to IAM

Access control on Claude Platform on AWS is handled by AWS Identity and Access Management (IAM). Each API route corresponds to an IAM action, a named permission that an AWS policy can allow or deny. All of these actions share the service prefix `aws-external-anthropic`, so the full name of the action for sending a message is `aws-external-anthropic:CreateInference`.

## The resource

The service's resource type is `workspace`. A workspace is identified by an Amazon Resource Name (ARN) of this form:

```text
arn:aws:aws-external-anthropic:{region}:{account-id}:workspace/{workspace-id}
```

The region segment is never left empty, and it holds the region that the workspace is bound to. The final segment is the tagged workspace ID, which begins with `wrkspc_`. Requests carry that same value in the `anthropic-workspace-id` header.

## Action names

Names follow the AWS `VerbNoun` convention: a verb such as `Create`, `Get` or `List`, followed by the thing it acts on. The verbs are assigned so that the wildcards `Get*` and `List*` mark out a clean read-only boundary.

The inference and model routes show the pattern:

| Route | Action |
| --- | --- |
| `POST /v1/messages` | `CreateInference` |
| `POST /v1/messages/count_tokens` | `CountTokens` |
| `GET /v1/models/{id}` | `GetModel` |
| `GET /v1/models` | `ListModels` |

Both model actions match the read-only wildcards. `CreateInference` and `CountTokens` start with other verbs, so neither `Get*` nor `List*` matches them. Token counting has an action of its own, separate from the one that authorizes message creation.